**`store.max_connections` in Claude apps gateway**

`store.max_connections` caps how many Postgres connections a single Claude apps gateway instance holds, and its default is five. On Cloud Run, compare it with the `--max-instances` flag, which the Google Cloud example sets to 8, and check the result against the connections your database still has available for the gateway. Include in that count the additional instances that a rolling update starts.